**Open Verification Portal** is the control an admin clicks to begin accepting the terms for Enterprise Frontier Safeguards (EFS) on Claude Models on Google Cloud (Anthropic managed) or Claude Platform on AWS. It sits on the Console's Grants or Programs page, at platform.claude.com/settings/grants. After clicking it, the admin follows the accept-the-terms instructions for the platform in use, since Google Cloud and AWS each have their own set.